**Q: If I switch off SSO for one of our Claude identity providers rather than deleting it, are those users blocked from signing in?**

The risk runs the other way. Turning off SSO for an identity provider in the setup portal turns off Require SSO on the domains that route to it and to no other identity provider with SSO set up. Users on those domains can then sign in without SSO. Before making the change, look at the **SSO sign-in at** column on the **Domains** page to see which domains depend on that provider alone. This applies to the multiple identity providers beta for Claude parent organizations enrolled in centralized management, on Enterprise plans and Claude Platform.